Computer use, the Skills API, and the Files API are three Claude Platform capabilities that Anthropic announced as generally available together. In the same announcement, computer use gained a new browser use tool meant for agents that work in web applications. Anthropic describes the combined purpose this way: developers can build agents that operate software, apply their team's expertise, and return finished files. Computer use handles operating software, the Skills API supplies expertise, and the Files API stores the documents an agent reads and writes.